**Troubleshooting: Claude misses information that is in the Skill's files**

*Symptom.* Your Agent Skill contains the right details in a bundled reference file, yet Claude works from incomplete information.

*Likely cause.* Check for nested references, meaning files that are linked only from other referenced files. This layout is too deep:

```markdown
# SKILL.md
See [advanced.md](advanced.md)...

# advanced.md
See [details.md](details.md)...

# details.md
Here's the actual information...
```

A file reached through another referenced file might be read only in part. Claude might preview it with a command such as `head -100` rather than reading it from start to finish, and the information it gathers is then incomplete.

*Fix 1: flatten the links.* Link each reference file straight from `SKILL.md`, the Skill's main instruction file, so that nothing is more than one level away:

```markdown
# SKILL.md

**Basic usage**: [instructions in SKILL.md]
**Advanced features**: See [advanced.md](advanced.md)
**API reference**: See [reference.md](reference.md)
**Examples**: See [examples.md](examples.md)
```

Direct links ensure that Claude reads complete files when it needs them.

*Fix 2: add a table of contents to long files.* For reference files over 100 lines, list the contents at the top:

```markdown
# API Reference

## Contents
- Authentication and setup
- Core methods (create, read, update, delete)
- Advanced features (batch operations, webhooks)
- Error handling patterns
- Code examples
```

A preview then still reveals the full scope of the file. From there Claude can read the whole document or go to the specific section it needs.